**Stopping one team's low cap from blocking work for another team**

Imagine the data team has a smaller spend cap than the platform team, and one developer serves both through Claude apps gateway. The gateway tracks one total per period for that person and applies the smaller group cap by default, so platform work could be cut off by the data team's limit. The administrator prevents this by giving the developer a per-user cap.